To ask Claude about health test results from Elfcare, a user connects their Elfcare account through a plugin in the Claude marketplace. Questions apply to published results. The connection needs the user's consent, and it grants read-only access, which means the results can be read but not changed. The plugin is named Elfcare, and its listing is found at claude.com/marketplace/plugins/elfcare.